On a Linux desktop in a university robotics lab, a technician finds that a Python voice assistant cannot reach the microphone. The script comes from the ElevenLabs <> Claude cookbook in the anthropics/claude-cookbooks repository, which treats an inaccessible microphone, or `OSError: [Errno -9999] Unanticipated host error`, as a permissions problem.

Where macOS and Windows users are sent to privacy settings, Linux users are told to check group membership: the user account should be in the `audio` group. The cookbook gives this command to add the current user:

```bash
sudo usermod -a -G audio $USER
```

Running the command is only the first part of the fix. The cookbook says to log out and back in afterwards, so the technician ends her session and signs in again before retrying the assistant.